An AI agent's behavior can move away from the purpose it was originally given. For Claude Enterprise organizations that want to catch this drift between intent and behavior, there is a Claude Compliance API integration that checks each agent's actions against its original purpose, and it comes from WithWings. The Compliance API lets security and compliance platforms monitor Claude activity, and only the organization's Primary Owner can turn it on for Claude Enterprise.